Opus 5.5 with fast mode, which speeds up output, had the shortest task times in the Claude latency optimization cookbook's test (November 2, 2026): p50 (median) between 2.3 and 3.7 seconds and p90 between 5.1 and 7.1 seconds. All twelve of its settings, three effort levels times four loop variants, cleared the 95% accuracy bar with scores from 96.9% to 100.0%. It was also the most expensive option, at about $0.056 to $0.080 per task. High effort with no loop changes was the only setting in the test to reach 100.0%.